**Q: My one-time Claude Code task now says "Completed" and seems switched off. Can I schedule the same one again, or must I start over?**

You can reuse it. After a one-off cloud scheduled task in Claude Code (research preview) runs, it turns itself off and the web UI marks it **Completed**. To run it again:

1. Open the task's edit dialog on the web.
2. Select **One-time** or **Once**, whichever label your dialog shows.
3. Set a new date and time in your local time zone.
4. Save.